When a pull request has failing checks, a merge conflict or open review feedback and its developer is away, review can stall. Anthropic's Claude Ship addresses this with an agent that works on those items in the cloud, called PR Steward (in beta). By design, approval and merging stay with the team. To make sure the desired approvals are required before a merge, Anthropic's advice is to set up branch protection.